A release engineer, Sofía, already zips every folder of agent instructions in her build pipeline. She assumes that her MCP (Model Context Protocol) server can simply point clients to the zip file. Under the MCP Skills Extension, SEP-2640 (created 2026-04-23, status Final), that option does not exist. An earlier revision did allow a skill entry to advertise pre-packed archives of the whole skill directory, in gzip-compressed tar and ZIP form, as an alternative way to retrieve the skill alongside its `uri`. The Core Maintainers removed archives during review, so archive distribution is not part of the extension. Sofía's server should instead expose each file of the skill directory, starting with `SKILL.md`, as its own MCP resource, conventionally under the `skill://` scheme, and hosts fetch those files individually with `resources/read`.